**Reviewing a guardrail policy for Claude Platform on AWS that has one deny, on `aws-external-anthropic:Delete*`. Which removal-type operations slip past it?**

The wildcard matches IAM action names, not HTTP methods, so anything whose action doesn't start with `Delete` is unaffected. Three cases to look at:

- Removing a skill version, `DELETE /v1/skills/{id}/versions/{version}`, maps to `UpdateSkill`.
- Removing a session resource, `DELETE /v1/sessions/{id}/resources/{id}`, maps to `UpdateSession`.
- Archiving an agent, `POST /v1/agents/{id}/archive`, maps to `ArchiveAgent`.

The first two use the HTTP `DELETE` method and are still allowed under your guardrail. To stop them, add `UpdateSkill`, `UpdateSession` and `ArchiveAgent` to the deny by name.